`angular.json` is the file where an Angular app registers the stylesheet of the Zoom Video SDK UI Toolkit, the pre-built video chat interface powered by Zoom Video SDK. The partner-built Zoom plugin for Claude instructs developers to add the toolkit's CSS path, starting from `node_modules`, as an entry in the `"styles"` array:

```json
"styles": [
  "node_modules/@zoom/videosdk-ui-toolkit/dist/videosdk-zoom-ui-toolkit.css"
]
```